Silence is not confirmation that your customer-managed encryption key (CMEK) is working, because some cases send no encryption key event at all. With that caveat, an organization on the Claude API can get an event after a key is disabled or Anthropic's access is removed, followed by a second event once the key works again. The feature that delivers these events is organization webhooks, which is in beta.